**An update won't fix a forwarding sign-in service**

Noor looks after identity systems at a museum. The museum's collections connector is deployed to Claude Desktop on 3P as a managed MCP server, meaning a connector that the organization places on users' devices, and it uses OAuth sign-in (`"oauth": true` in its `managedMcpServers` entry). After a reorganization, the sign-in service answers token requests by forwarding them elsewhere. A colleague suggests updating the app, having heard that newer versions follow redirects.

Updating won't help. No version of Claude Desktop follows a redirect from a managed server's authorization server, the service that handles its OAuth sign-in, on metadata and token requests. The allowance in 20.10192.0 or later covers only an HTTP 307 or 308 redirect from the managed server itself that changes nothing except a trailing slash.

Noor's authorization server has to answer metadata and token requests without redirecting them.